**Why a script-based hook stays out of server-managed settings**

A hook's scripts exist only on the machines where an administrator copied them, while server-managed settings reach other computers too, including ones without those scripts. For that reason, a plugin hook copied for Claude Desktop SSH sessions shouldn't be defined in them. Put it on the remote machine itself, in the managed settings file or the Claude Code MDM (mobile device management) policy. Check beforehand that Claude Code applies that source, and make the file readable by all users the hook covers.